Diligence is the 4D Framework competency that the Claude Academy course AI Fluency for Builders ties to owning what a builder ships. That ownership stretches from the question of whether something should exist to whether it is serving users after launch. Learners practice making the call to ship it, fix it or stop it, with feedback loops and tests acting as a safety net.